A team lead at a property management firm is splitting up the work of adding Zoom calls to the firm's Electron app, and he wants tickets that follow the order in which the code will run.

The Zoom plugin for Claude, in the partner-built folder of anthropics/knowledge-work-plugins, recommends this runtime sequence for Electron Meeting SDK integrations:

1. Initialize the SDK wrapper.
2. Authenticate with an SDK JWT (JSON Web Token).
3. Configure meeting parameters and settings controllers.
4. Join or start the meeting.
5. Bind meeting controllers and events.
6. Optionally add raw data and advanced modules.
7. Leave the meeting and release SDK resources cleanly.

The plugin gives three reasons for this order. Controller operations before successful authentication or join usually fail or have no effect, settings should be applied before joining where possible, and cleanup prevents stale state and callback leaks on relaunch.